**`platform_clearance_workspace_grant_request_cleared`**

`platform_clearance_workspace_grant_request_cleared` is one of the activity types in the Claude Compliance API feed, `GET /v1/compliance/activities`. It records that a workspace's clearance grant request was removed. The entry carries an `actor`, a `grant_type` string with the clearance grant type, and a `workspace_id` string with the tagged ID of the workspace concerned.

```
GET /v1/compliance/activities?activity_types[]=platform_clearance_workspace_grant_request_cleared
```